**Naming the library instead of defining the format**

An agent that must pull text out of a PDF needs to be told which tools to use: pdfplumber for text extraction, with pdf2image plus pytesseract as the fallback for scanned documents. A few lines of Python complete the guidance:

```python
import pdfplumber

with pdfplumber.open("file.pdf") as pdf:
    text = pdf.pages[0].extract_text()
```

An opening paragraph describing PDF as a common format holding text and images would only add length. The tool instruction followed by this snippet is the better way to write such an entry in the `SKILL.md` file of an Agent Skill.